**Q: Which commands build and run a TypeScript MCP server, and when can I call it done?**

The Node/TypeScript guide in the mcp-builder skill of Anthropic's anthropics/skills repository, for projects already on v1 of the MCP TypeScript SDK, says to always build the TypeScript code before running it. It lists three commands:

```bash
# Build the project
npm run build

# Run the server
npm start

# Development with auto-reload
npm run dev
```

In the guide's sample `package.json`, these map to `tsc`, `node dist/index.js` and `tsx watch src/index.ts` respectively. As for being done, the guide says not to consider the implementation complete until `npm run build` completes successfully.